**Save session files before uninstalling from Kubernetes**

No session keeps its files through an uninstall of self-hosted Claude Managed Agents from Kubernetes, whatever the session's age. Copy anything needed ahead of time. The `/workspace` volumes are destroyed along with the Secrets and any database that lives with the stack, while a database hosted outside the stack's namespaces survives. The boundary is set by the two namespaces that the uninstall deletes in full: `cma` and `cma-server`.